# Glossary of Console labels for Sign in with Claude apps

These labels appear on an OAuth app's pages in the Claude Console for Sign in with Claude, which is a beta service.

**Test users.** A list on the **Settings** tab. A new app begins in testing, and only people on this list can sign in. The creator is included automatically. Everyone else, colleagues too, is entered by Claude account email address with **Add**, followed by **Save changes**.

**Submit for review.** The button that publishes an app so that, once approved, any Claude user can sign in. It is clicked twice: on the app's page to begin, and in the dialog box to finish.

**Prove your domain.** A step the dialog box may show between those two clicks. It gives you a DNS record that demonstrates control of the app's domain.

**Include your connectors.** Another step the dialog box may show, for submitting connectors together with the app's review. The dialog may also present a checkbox to accept terms, which you select before the final click.

**Who can link.** The audience setting on the **Settings** tab. Choosing your own organization and saving turns the status to **Active** with no review by Anthropic, and nobody outside that Claude Console organization can sign in.

**Any Claude user.** An option under **Who can link** for opening an organization-only app. It is offered when Anthropic has approved the app, and the homepage must be on a proven domain.

**Test users only.** The option offered under **Who can link** when Anthropic hasn't approved the app.